An advertiser who wants to handle Facebook, Instagram and TikTok campaigns from Claude can find a plugin for that purpose in the Claude marketplace. It reaches Meta Ads and TikTok Ads by way of a Social Ads MCP (Model Context Protocol) server that Adspirer hosts. Adspirer is also the plugin's maker, and the plugin is called Adspirer Social Ads.